**order of operations: bump `anthropic` to 1.x first, or drop Python 3.9 first?**

Raise the Python floor first. Python 3.10 is the oldest version that the `anthropic` Python SDK 1.x supports, so a project that still allows 3.9 or earlier has to move its minimum to 3.10 before adopting 1.x.

The floor can be declared in several places. Search manifests, CI config, `tox.ini`, `noxfile.py`, `.python-version` and your `Dockerfile` for `requires-python`, `python_requires`, `python-version`, `py39` and `3.9`:

```bash
rg -n -F -e requires-python -e python_requires -e python-version -e py39 -e 3.9
```

Leave virtualenvs, `.git`, build output and vendored code out of that search. A project whose floor is already 3.10 or higher has nothing to change here.